A market-research product hands long jobs to a Managed Agents session. Its developer set up tracing in the client and sees a record for each event sent to the session, yet nothing shows the model requests that the agent made while assembling a report.

Two kinds of OpenTelemetry tracing divide this work. SDK tracing, emitted by the Anthropic SDK inside the application, covers the requests that the developer's code sends. API tracing covers the session itself and the agent's work in it, such as model requests and the tools that the API runs. The missing activity falls under API tracing, so the developer sets that up as well.

With both active, a request's SDK span and API span (their trace records) share a name, and the span kind or `service.name` distinguishes them. SDK tracing for Managed Agents is available on the Claude API, Claude Platform on AWS, and Claude Models on Google Cloud (Anthropic managed).